**Q: `STS AssumeRoleWithWebIdentity failed` in Claude for Office. Bad gateway token?**

No, that one is an AWS configuration problem. When the `Raw error:` block of a Claude for Office add-in error paste shows `STS AssumeRoleWithWebIdentity failed`, the `debug` command of the claude-for-msft-365-install plugin attributes it to a misconfigured AWS IAM OIDC provider or a wrong role trust policy, so those are the two things to inspect. A token problem looks different. When the add-in calls an LLM gateway and the raw error is `HTTP 401/403`, the cause is a bad token or the gateway rejecting the key.